**Q: I want Claude to quit generating as soon as it writes a marker like `END`. How do I set that up, and how will I know the marker was the reason it stopped?**

Pass your markers in the Claude API's `stop_sequences` parameter, an optional array of strings that is also accepted in the `params` of a beta Message Batch request:

```json
{"stop_sequences": ["END"]}
```

When the model encounters one of those strings, generation stops. The response's `stop_reason` is then `"stop_sequence"`, and a separate response field named `stop_sequence` contains the string that matched, which helps when you supplied several. If the model instead finishes its turn naturally, `stop_reason` is `"end_turn"`.